# Questions and answers: Claude Code commands and cloud sessions

A cloud session is a Claude Code session that runs in the cloud. Four commands relate to cloud sessions in different ways.

**How do I connect GitHub for cloud sessions?**
Run `/web-setup`. It connects your GitHub account for cloud sessions by using the credentials of your local `gh` CLI.

**Can I bring a cloud session into my terminal?**
Yes, with `/teleport` or its short form `/tp`. A picker opens, and Claude Code then loads the conversation into the terminal where you ran the command. A claude.ai subscription is required.

**Can I still send a plan to the cloud with `/ultraplan <prompt>`?**
No. That command, which previously sent a planning task to a cloud session for review in the browser, has been removed. Use plan mode instead.

**Can I set usage-report tags in a cloud session?**
No, `/tags` isn't available in cloud sessions. Where it is available, `/tags [tag=value ...|clear]` chooses up to five of your admin's tags for the session's usage reports, and `/tags` on its own shows a list to pick from. The command is offered on Enterprise plans, depending on the organization's data and compliance setup. It also needs all of the following:

- Claude Code v2.1.345 or later
- a claude.ai sign-in
- feature-flag fetching
- a tag with predefined values that is **Optional** or **Required** for **Chats and sessions**